**Why `ping` has special status in MCP**

`ping` is primarily a keep-alive and health-check mechanism, which is why SEP-2260 (2026-02-16) treats it differently from other Model Context Protocol (MCP) server requests. For servers on the Streamable HTTP transport, it allows SSE streams to stay open for extended periods when there are no notifications or requests to send. The proposal also said that future transport implementations will remove the need for dissociated pings, meaning pings not tied to a client request.